**`EnvironmentWorker` offers two ways in**

`EnvironmentWorker`, the SDK worker for self-hosted Claude Managed Agents (beta), can be started through either of two methods. `run()` (Go: `Run()`) claims sessions and runs them in the same process, and it hands along each work item's secret, the credential Anthropic issues for that session, on its own. `handle_item()` (TypeScript: `handleItem()`; Go: `HandleItem()`) serves a work item that something else has claimed. With that method, supplying the secret is your job. Set `ANTHROPIC_WORK_SECRET` in the sandbox's environment, or use the `work_secret` argument (TypeScript: `workSecret`; Go: `WorkSecret`).